Ethics, safety and values weighed alongside model quality when one university compared several AI providers over a period longer than a year. Its Chief Digital Officer, Jeff Rubin, said those qualities at Anthropic matched the institution's aims within higher education, and he described being treated "as a partner, not a standard vendor relationship." The evaluation, recounted in Anthropic's case study, ended with Syracuse University selecting Claude.